**`programs.cyber.status` and the value `active`**

`programs.cyber.status` on a Claude API user profile (beta) reads `active` in two cases: at least one Cyber Verification Program tier is `active`, or the profile has the program's access to earlier models. That access is not a tier. A profile that has it alone reads `active` with every tier `inactive`, or with `tiers` `{}` on a response that does not report tiers. The `programs` object is present when no user-profiles beta header is sent.

```json
{
  "cyber": {
    "requirements": null,
    "status": "active",
    "tiers": {
      "a": { "status": "inactive" },
      "b": { "status": "inactive" },
      "c": { "status": "inactive" }
    }
  }
}
```